**Q: Our agent works on our own GitHub repos, so I was going to put `github.com` in the ceiling and move on. Why does the openshell-policy quickstart say to be careful with that?**

A host is not a tenant, as the `openshell-policy` quickstart in anthropics/claude-quickstarts puts it. The ceiling is the signed file that caps network access for an agent in an NVIDIA OpenShell sandbox. Allowing `github.com` or an object store there allows every account on that host, including one an attacker owns, which the agent could reach with credentials the attacker supplies in the prompt.

The fix is to pin the paths to your organization, for example `/repos/<org>/**`. On a shared host, allow write methods only under such a path.